A sports-analytics startup's audit script treats any Claude plugin without a bad verdict as safe. Reading the raw responses, a developer finds that some "safe" plugins have no verdict at all.

The basic scan tests in a Plugins API security inventory look for an `assessment` of `warn`, `fail` or `unknown`, or a `status` of `errored`. A plugin with no completed scan reported can pass all of them. A stricter, optional test covers it: flag each plugin whose `content_scan` (the served version's scan result) is `null`, or whose `content_scan.assessment` is `null`.

Before turning it on, consider the volume. Where content scanning is off, this test can flag every plugin. The fields come from `GET /v1/organizations/plugins?limit=100`, which accepts an Enterprise Admin API key with `read:plugins`. The Plugins API serves Claude Enterprise organizations only, excluding those with HIPAA readiness enabled.